After your process has run a custom tool for a Claude Managed Agent, the output has to reach the paused session and be matched to the right call. The match is made by copying the ID of the `agent.custom_tool_use` event into `custom_tool_use_id`, and the output goes along as JSON text. In Python, the beta method `client.beta.sessions.events.send` delivers both in an event of type `user.custom_tool_result`.

```python
import json

# tev is the stored agent.custom_tool_use event; result is the tool's output dict
reply = {
    "type": "user.custom_tool_result",
    "custom_tool_use_id": tev.id,
    "content": [{"type": "text", "text": json.dumps(result)}],
}
client.beta.sessions.events.send(session_id=session.id, events=[reply])
```